**Do I owe a reply for a denied custom tool call in Managed Agents? And what if the permission is missing?**

*Writing an exhaustive match in Rust on `evaluated_permission` and unsure about the last arms.*

For `Deny`, send nothing: the server answers that `AgentCustomToolUse` call itself. When the permission is absent or has a value your code doesn't recognize, don't execute the tool. You can return `anthropic::Error::other(...)` from your loop, and the session stays open. With the Rust SDK for Claude Managed Agents (beta), where `Permission` aliases `BetaManagedAgentsAgentEvaluatedPermission` and `call` is the event's payload:

```rust
match &call.evaluated_permission {
    Some(Permission::Allow) => { /* run the tool and send its result */ }
    Some(Permission::Ask) => { /* send a confirmation */ }
    Some(Permission::Deny) => {} // the server answers it
    other => {
        let problem = format!("Not running {}: its permission is {other:?}", call.id);
        return Err(anthropic::Error::other(problem)); // the session stays open
    }
}
```